**We run self-hosted Claude Managed Agents with Docker Compose, and I moved `agent-identity` into `compose/` during setup. How do I put together settings for the gateway test command?**

`cma-server check-gateway`, which tests an MCP gateway with valid and invalid agent identity tokens, gets a file of its own, such as `check-gateway.yaml`. Copy only the `mcp` and `agent_identity` sections from the server's settings, along with `limits.mcp_call_timeout` if the server sets it.

Next, edit `key_file` in the copy so that it holds the key's path on the machine where you run the command. Normally that's something like `./agent-identity/signing-key.pem`. After your move, the `agent_identity` section looks like this:

```yaml
agent_identity:
  issuer: https://agents.example.com
  key_file: ./compose/agent-identity/signing-key.pem
  direct:
    audiences:
      - audience: https://mcp-gateway.example.com
        urls:
          - https://mcp-gateway.example.com
```

Remember the `mcp` section, which this excerpt leaves out.